Priya runs the IT help desk at a university research office. Tickets keep arriving that say "my colleague can pick a model that I can't," and she has no way to check how access is set up, so each one goes to the busy department Owner.

The admin permission she needs on her Claude Enterprise custom role is Identity & Access. At View or Manage, it unlocks three pages in organization settings: Groups, Roles, and Models. The Models page holds the default model and model access.

View is enough for diagnosing tickets. Manage deserves caution, because it lets a member create and edit groups and roles, including their own role definition, and so expand their own access. The permission takes effect only when Priya's role is set to "Custom."